To keep requests small, a home-renovation advisor built on Opus 5.5 has four home-made helpers. One cuts the oldest turns, one swaps old turns for its own summary, one shortens earlier tool results, and one removes room photos once a size cap is hit.

All four are edits to earlier turns under preserved thinking, which Opus 5.5 and later models have. The Claude API records every message before a `thinking` block in that block's `signature` and requires the resent history to match. Truncation, client-side compaction, old tool results trimmed later, and media dropped by a size cap each change that history. The result is lost reasoning after the edit point (`drop_block`) or a failed request (`error`).

The advisor should send its history append-only. The API's own threshold compaction and context editing never count as edits, because the check compares the conversation as the client sent it.